So that a user can check sensitive figures before they are saved, Claude restates labor rate, burden rate, margin rules and downtime cost exactly once during Claude for Manufacturing setup. Everywhere else it refers to them by name only: the approval question carries no numbers, and after writing, Claude says something like "labor rate is confirmed in the plant profile". The single place the values appear is a part of the `onboarding` skill's approval draft headed "Commercial rates — internal, check these before you say yes".